**What `unauthorized_client` signals when linking completes**

`unauthorized_client` can appear at the end of linking in Linked billing, the Claude Platform beta in which customers pay for your product's Claude usage through their own Claude organization. In that final step, your back end trades a one-time code for a connection to the customer's organization, and the exchange fails with this error if the app lacks a default workspace. The refusal doesn't spend the code. Set the default workspace, then submit the identical code again before its 5 minutes run out.